A driving-theory study app runs on Claude Sonnet 5.6, and partners in Dhaka, Mombasa and Ibadan want local versions. The developer, who has shipped only Spanish so far, needs a sense of how far Bengali, Swahili and Yoruba trail.

Anthropic publishes zero-shot Global-MMLU scores, from a 42-language extension of the MMLU test set, as a percentage of the model's own English score. For Claude Sonnet 5.6, with adaptive thinking at `max` effort, Spanish tops the non-English languages at 99.2%. Bengali, at 98.0%, marks the bottom of the band that holds all but two of them. The exceptions are Swahili at 97.7% and Yoruba at 95.0%.

Bengali and Swahili differ by less than about 1 percentage point, which is within measurement noise; Yoruba clearly sits lower. These figures compare languages within Sonnet 5.6 only, and the developer should still test each version.